While debugging her team's proxy, Hana sees one rejected request appear three times in the logs. The second copy matches the first, and the third is missing some content from earlier turns. She wants a single failure per error so the logs are easier to read.

Those extra copies come from Claude Code. When it gets a `400` or `422` that it doesn't recognize, it can retry the request twice, except on a direct connection to the Claude API. The first retry is sent unchanged. The second leaves out the thinking blocks from earlier turns.

Setting `CLAUDE_CODE_DISABLE_REPLAYED_THINKING_PROBE` to `1` turns off both of those retries:

```bash
export CLAUDE_CODE_DISABLE_REPLAYED_THINKING_PROBE=1
claude
```

The variable requires Claude Code v2.1.334 or later. On a direct connection to the Claude API, these two retries don't happen in the first place.